When a hosted app needs a Postgres, MySQL, Redis or MongoDB database, Claude can create one and connect it to the app on the user's behalf. The tools provided for database work are `ample_database_create`, `ample_database_get`, `ample_database_list` and `ample_database_delete`. They belong to Ample Computer, the website and app hosting plugin whose Claude marketplace listing describes this feature.